A repository maintainer wants every coding agent that works in his project to know how to use the team's MCP servers through `mcpdo`. He was about to copy help output into the project's agent instructions by hand.

`mcpdo`, the experimental connect-once client in the `@modelcontextprotocol/inspector` package, provides this material through `agent-help`. On its own, `mcpdo agent-help` prints the guide for coding agents. With `--skill-path`, it prints the path of the installable agent skill file, which teaches an agent to drive `mcpdo`. With `--instructions`, it prints a block meant to be appended to a project's `CLAUDE.md` or `AGENTS.md`, which fits the maintainer's goal:

```bash
mcpdo agent-help
mcpdo agent-help --skill-path
mcpdo agent-help --instructions >> CLAUDE.md
```

A project that uses `AGENTS.md` appends the block to that file in the same way.